How can a software company tell that customers truly want a feature before building it? A founder weighing her roadmap could look at what happened at Notion, as told in Anthropic's Claude Managed Agents case study. A demo showing agents working on a kanban board went viral. Afterward, Notion's customers began building their own integrations, rigging together webhooks and custom servers to get Claude running inside Notion. That homemade work made the case for building agents natively within the workspace. Eric Liu, Product Manager at Notion, described the signal this way: "We saw that customers were willing to jump through hoops to have a native experience of agents within Notion, and Claude was the one people wanted most." The evidence covered both the demand for a native experience and which model customers preferred.